Whether you edit a line or remove it depends on what your `.env` looked like before you rolled back self-hosted Claude Managed Agents on Docker Compose. An existing limit goes back to its recorded value, and a line that you added is deleted. Either way the line is `CMA_SANDBOX_WORKSPACE_KEEP`, which controls idle cleanup of `/workspace` files. Do this only on a release later than 0.17.x and once your usual idle limit has passed since any restore. Copy wanted files beforehand. With no session running, since it stops running sandboxes, apply the change from the running release's Compose directory:

```bash
docker compose up --build -d
```